**The risk that remains after approvals and value lists**

Injected text can't push through an unapproved refund when application code refuses such calls. It might, however, steer Claude toward a different approved refund, another address on the application's list, or a different moment for the step. Three habits reduce that exposure without eliminating it: distrusting tool output, labeling the origin of outside text, and escaping `<` and `>` in it. This remaining risk applies to async tools, the Claude Messages API feature for answering slow calls with `status: "running"` and finishing them later.